**Questions a new engineer asks about Anthropic's Claude API tools**

*How many kinds of official tooling are there?*
There are four. Anthropic provides a command-line tool named `ant`, a family of client SDKs, a Terraform provider named `anthropics/anthropic`, and a group of libraries and integrations that make Claude available inside another framework's API surface.

*Which languages have a client SDK?*
Python, TypeScript, C#, Go, Java, PHP, Ruby, and Rust each have one. The Rust SDK is in beta. All eight are general-purpose clients for the Messages API.

*Do the client SDKs stop at the Messages API?*
No. They also cover Claude Managed Agents and most of the Admin API. Admin API coverage is not complete, so confirm that the operation you need is included before you plan around an SDK.

*I want our workspaces defined in files that teammates can review. Is that an SDK job?*
The Terraform provider is the tool made for it. With `anthropics/anthropic`, you manage Claude Platform resources such as workspaces and agents declaratively, as code.

*If I install an SDK, does it run an agent for me?*
The client SDKs, the `ant` CLI, and the libraries are for calling the Claude API yourself: you send each request and you handle each response. The agent loop, tool execution, and runtime come from a higher-level set of products, which are Claude Code, the Claude Agent SDK, and Claude Managed Agents. A client SDK covers Claude Managed Agents, but in that arrangement Managed Agents supplies the loop.